The D&B Risk Analytics plugin, which Dun & Bradstreet lists in the Claude marketplace, counts `RAPublicFilingsTool`, `RAGovernmentIndicatorsTool` and `RASpecialEventsTool` among its 24 tools. The three appear one after another in the tool list and, like every other tool in the plugin, start with "RA" and end with "Tool".